**Only a failed revision 1 in Helm history**

When `helm history mcp-tunnel -n mcp-tunnel` lists a failed revision 1 and nothing else, the first Helm install of a Claude Enterprise MCP tunnel failed. To run setup again from that state, remove the release and then install the chart a second time. The `mcp-tunnel` Secret must be kept, and the removal command leaves it in place: `helm uninstall mcp-tunnel -n mcp-tunnel`. These commands assume the default install name.